**`curl` worked, but Claude never saw the event**

When a test POST to a Claude Code webhook channel goes through and Claude shows no sign of it, start by checking whether the channel's MCP server is healthy. Dependency and import errors in the server file are the usual cause of a `failed` status, and the command that displays that status is `/mcp`. The stderr trace ends up in `~/.claude/debug/<session-id>.txt` once the session is relaunched as `claude --debug --dangerously-load-development-channels server:webhook`, where `webhook` is the server's name. Channels are in research preview.